An outside accountant for a small veterinary practice opens the month-end report and wonders where the transaction list came from. Was it a single export, or was it pieced together from several kinds of records?

The month-end-prep skill in Anthropic's Small Business plugin tells Claude to make that visible in the close packet, the document forwarded to accountants and lenders. The instruction reads: "Name the ledger and, where its register was assembled from parts, say which parts." The ledger is the accounting system that ran the close, which may be MYOB, NetSuite, QuickBooks, Xero or Zoho Books.

For Xero, the skill's example lists the parts in parentheses:

```
Reconciled: Xero (ledger: bills, invoices, and bank transactions), Shopify
(settlements), PayPal, Ramp (cards).
```

From that line the accountant learns that Xero was the ledger and that its register was put together from bills, invoices and bank transactions.